Most preservations of Claude Platform content come after a person at Anthropic has reviewed it, but human involvement is not required for the customer to be told. If an automated safety pipeline starts the preservation, Access Transparency still adds a record to the Compliance API Activity Feed, because the record exists to show that content is now being kept past standard retention, independent of who or what decided it. The type of that record is `cmek_preserve`.